A Claude API 400 response that rejects disabled thinking and then mentions both an adaptive default and `budget_tokens` reads as follows:

```text
"thinking.type.disabled" is not supported for this model. Thinking defaults to adaptive mode when not specified; use "thinking.type.enabled" with "budget_tokens" for extended thinking.
```

The error type is `invalid_request_error`. It appears after an attempt to turn thinking off with `{"type": "disabled"}` as the `thinking` value, and the model that returns it is Claude Mythos Preview, which always thinks.